A parking-garage operator wants its Claude Managed Agents assistant to check free spaces in a gate system that requires a secret, and a vault credential doesn't fit the setup. The engineer's first design is a small public relay server that the sandbox would call.

A custom tool, which the operator's own application executes, removes the relay. After the tool is registered, the exchange runs like this:

1. The agent emits an `agent.custom_tool_use` event.
2. The orchestrator reads the event's `evaluated_permission` and proceeds only if the call is allowed.
3. Using the credential it already holds, the orchestrator makes the authenticated call to the gate system.
4. It replies with a `user.custom_tool_result` event.

Request and reply travel over the same authenticated event stream. No public endpoint is exposed, and the secret never reaches the sandbox; the agent gets only what the orchestrator returns.